**My understanding is that /explore-data only works against a connected warehouse, so a CSV on my laptop is no use. True?**

No. The /explore-data skill in the data plugin of anthropics/knowledge-work-plugins handles files too. Given a CSV, Excel, Parquet or JSON file, it tells Claude to read the file, load it into a working dataset and infer the column types from the data.

The path differs when a data warehouse MCP server is connected. Claude is then told to resolve the table name first, handling schema prefixes and suggesting matches if the name is ambiguous. Next it queries the table metadata: column names, types, and descriptions if they are available. Finally it runs profiling queries against the live data.